A non-null `next_page` means that more pages remain in a Claude Tag API list, however few items the current page holds. Channel lists show why this matters: a page can contain fewer channels than `limit`, the requested page size, or no channels at all, and still include a cursor. The item count is therefore not a stop condition, and only `"next_page": null` is. The Claude Tag API is a beta for Claude Enterprise organizations only.